Someone setting up Stripe for Claude Tag might expect an MCP (Model Context Protocol) server, or might assume that the integration is a connector that a member added personally in claude.ai. Both assumptions are wrong for this integration. Requests go to Stripe's HTTP API, and the piece that makes them is the Stripe connector listed under **Claude's connectors** in Claude Tag.